`doc-code` shows a slice of code in pages made with the html-plan plugin from Anthropic's claude-plugins-community repository. For code that exists it takes `src` plus `lines="a-b"`, and `lines="40"` is one line. The pack tool reads the file under `--root` and stamps the commit if that folder is a git checkout, while `ref="<sha|branch>"` reads it from git. For code that does not exist, the skill says to paste a sketch and say "sketch" in `title`. There, `lang` sets the highlighting and `start="38"` sets the first line number.

```html
<doc-code src="server/src/mail/send.ts" lines="20-34" hl="27">
</doc-code>
```